A PHP project can run `composer update` and remain on an older Anthropic SDK, because that command by itself does not go beyond the version constraint already set. To reach Claude API version `2026-10-21`, run this instead:

```bash
composer require "anthropic-ai/sdk"
```

It upgrades the `anthropic-ai/sdk` package to 1.0.0, the earliest PHP release on `2026-10-21`. On Amazon Bedrock, that API version is offered just for Claude 4.7 and later models.